The `.md` suffix on a Claude Platform documentation URL means that platform.claude.com returns the page as Markdown. Either `curl` or a web fetch tool can read such a URL:

```bash
curl https://platform.claude.com/docs/en/release-notes/overview.md
```

This method is the fallback. The Claude Platform docs MCP server is the recommended route, and direct fetching takes over when that server's tools are not available or when a call to one of them fails. An agent should try the fetch rather than assume that it is blocked.